Every morning a procurement coordinator copies delivery statuses from one system into another. By noon she has covered the biggest suppliers, and the smaller ones wait again. Her team knows what ought to be done; the hours run out first.

Marek Paris, co-founder and CPTO of Duvo, described this gap as the thing his company set out to fix. In Anthropic's customer case study, he said: "We wanted to close that gap between knowing what should happen and actually making it happen. Across every transaction, every supplier, every system."

Duvo pursues that aim with AI agents built on Claude. One agent run might pull delivery status for 50 purchase orders from a supplier portal, compare it with SAP, decide whether to escalate or auto-correct, and send follow-up emails. High-risk actions require human approval. At Rohlik Group, inbound delivery confirmations rose from 52% to 90%, covering every supplier daily.